**Q: I've posted plenty of jobs, and the fiddly bits always slow me down, like company names that match more than one entry, or not knowing whether a listing actually went up. Does Claude's LinkedIn Hiring Pro plugin help with any of that?**

It does. LinkedIn Hiring Pro is a Claude marketplace plugin through which eligible LinkedIn members can post one free job, and its connector to LinkedIn can handle three such tasks. First, it can resolve ambiguous matches for the company and for the location. Second, it can complete work-email verification in cases where that verification is required. Third, it can show the job's status, telling you whether the listing is live or under review.